**My sister says Claude's Research with Google Workspace was pitched for everyday life too, like students and parents, and not only for offices. Is she right?**

She is. Anthropic's April 15, 2025 announcement included both groups among its suggested uses of Research, Claude's multi-search feature, together with the Google Workspace integration. University students can work with Claude to analyze materials and notes from past courses while it searches for the latest academic research, interactive learning resources and expert explanations, ending in a personalized study plan. Parents can have Claude scan emails and calendar events to highlight important commitments. At the same time it can search the web for updated school calendars, local community events and weather forecasts that might affect family plans.